Replay Theater, a mod (hook-based plugin) that replays Claude's file edits from the last turn, was tested in Claude Code with two kinds of change. A rename across three files made 5 edits, and the pane stepped through all of them using the Prev, Next and Close buttons. A Write tool call that created a new file showed as one step. The test runs used Claude Sonnet 5.